**Q: Okay, so Android has Gradle settings for this, but what do I configure on iOS to shrink an app that embeds the Zoom SDK? And how would I know it worked?**

You configure nothing by hand. For iOS, the method recommended in the SDK Size Optimization guide of the Zoom plugin (in Anthropic's knowledge-work-plugins repository) is App Store App Thinning. When an app is distributed through the App Store, App Thinning automatically delivers only the architecture slice each device needs, with no manual configuration. To check the result, open Xcode and go to Window → Organizer → Archives → App Thinning Report. The guide lists the expected saving as automatic and per-device.